**DateTime parse error from TRES. What format does it want?**

It wants ISO 8601 with a timezone. According to the tres-settings-management skill in the TRES Finance plugin for Claude Code, a DateTime parse error in the TRES MCP GraphQL API means the value's format is wrong. A valid example is `"2025-01-01T00:00:00+00:00"`, where `+00:00` is the timezone offset. A field such as `minLastSyncedAt` takes its value in that form:

```
minLastSyncedAt: "2025-01-01T00:00:00+00:00"
```